**Q: In a streaming Claude Agent SDK session I switched models, then called `setModel()` with no argument to get back to the one in my options. It didn't go back. Why?**

Omitting the argument doesn't restore your original choice. `setModel()` in TypeScript, or `set_model()` in Python, called without an argument switches the session to Claude Code's default model rather than the model you passed in options. To return to your starting model, name it:

```typescript
// session is the object query() returned
await session.setModel("claude-sonnet-5");
```

A model switch can also change the permission mode. If the session is in auto mode and auto mode doesn't support the new model, the session changes to `default` mode.